An inaccurate system clock is worth ruling out when the Zoom Meeting SDK for Windows returns an authentication error code, because validation of a JWT depends on time. So is a firewall that blocks the Zoom domains `*.zoom.us` and `*.zoomgov.com`. The token itself should be no more than an hour old, consist of three dot-separated parts, and match the app's SDK Key and Secret. These checks come from the Zoom plugin's Windows checklist in Anthropic's knowledge-work-plugins repository.